Thinking budgets and assistant prefills work with Claude Haiku 4.5 on every Claude API version, and sampling parameters work with it on version `2023-06-01` only. Moving such requests to Claude Haiku 5.5 produces 400s. That model refuses a prefill, refuses `thinking: {type: "enabled", budget_tokens: N}`, refuses any `top_k`, and refuses `temperature` or `top_p` at non-default values. Under API version `2026-10-21`, even a default value of `temperature`, `top_p` or `top_k` fails.

Claude Haiku 5.5 answers this field with a 400 whatever its value:

```json
{"top_k": 40}
```